**Handing over a Claude gift yourself**

Some givers wanted to tuck a Claude gift into a card, text it to a friend, or present it face to face. For them, the link went to the buyer, who was free to share it in any way they liked. This was the shareable link option of Claude gift subscriptions, and it covered gifts bought before purchasing became unavailable.